**Non-promptable offering (Claude Platform)**

A non-promptable offering is one in which your product, not your own customer (the end customer), determines what Claude can be used for. It restricts the instructions going to Claude, the output coming back, or both. Instructions are limited when end customers click a button, pick an option or supply content while only you write the instructions. Output is limited when they receive only what your product allows, such as answers about their own bookings. Either limit must be enforced by guardrails in the product. An unenforced limit does not count toward the non-promptable classification.